**Flashcards: Old and Outgoing Claude Models**

Unless a card says otherwise, dates and statuses refer to the Claude API, Claude Platform on AWS, Claude Models on Google Cloud (Anthropic managed) and Microsoft Foundry. Amazon Bedrock and Google-managed Google Cloud keep separate schedules.

**Q:** Which deprecated model has neither an alias nor a fixed retirement date?
**A:** Claude Mythos Preview. It is called by its full ID, `claude-mythos-preview`, and its retirement date is TBA.

**Q:** Claude Sonnet 4.5 is retired. Where can it still be reached?
**A:** Through Amazon Bedrock's `bedrock-runtime`. On the four platforms listed above, `claude-sonnet-4-5-20250929` was retired on Nov 30, 2026.

**Q:** Name the three models retired on Jul 21, 2025.
**A:** Claude Sonnet 3 (`claude-3-sonnet-20240229`), Claude 2.1 (`claude-2.1`) and Claude 2.0 (`claude-2.0`).

**Q:** A script uses `claude-3-5-sonnet-20240620`. Does switching to `claude-3-5-sonnet-20241022` fix it?
**A:** No. Both IDs are Claude Sonnet 3.5, and both were retired on Oct 28, 2025.

**Q:** Which retirement came first in 2026?
**A:** Claude Opus 3, `claude-3-opus-20240229`, on Jan 5.

**Q:** Which Sonnet and which Haiku were retired together on Feb 19, 2026?
**A:** Claude Sonnet 3.7 (`claude-3-7-sonnet-20250219`) and Claude Haiku 3.5 (`claude-3-5-haiku-20241022`).

**Q:** When did `claude-3-haiku-20240307` stop being available?
**A:** That ID is Claude Haiku 3, retired on Apr 20, 2026.

**Q:** Two retired IDs end in `20241022`. Were they retired on the same day?
**A:** They were not. The Claude Sonnet 3.5 ID went on Oct 28, 2025, and the Claude Haiku 3.5 ID went on Feb 19, 2026.